The `data` value of a `base64` source, in a Claude API `document` block with citations, is a string containing the encoded PDF. Python builds it in three moves: `read_bytes()` loads the local file, `base64.standard_b64encode` encodes those bytes, and `.decode()` turns the result into a string.

```python
import base64
import pathlib

pdf_base64 = base64.standard_b64encode(
    pathlib.Path("/path/to/document.pdf").read_bytes()
).decode()

source = {
    "type": "base64",
    "media_type": "application/pdf",
    "data": pdf_base64,
}
```